**How the tool runner's loop advances and stops**

The tool runner is a beta helper in Anthropic's SDKs for the Claude API. It runs the agentic loop, meaning the cycle in which Claude asks for a tool, the application executes it, and the result goes back to Claude.

From the program's point of view, the runner is an iterable, and each item it produces is a message from Claude. At every step the runner looks for a tool use request. When it finds one, it executes that tool, returns the output to Claude without any code from you, and hands your loop Claude's next message.

Three things can bring the loop to an end:

1. Claude sends a message that contains no tool use.
2. The runner hits its iteration cap, which exists only if you set one.
3. Your loop body executes a `break` statement, which is allowed on any iteration.

The cap is spelled differently across SDK languages. Its usual name is `max_iterations`. C# and PHP use `maxIterations`, Java uses the method `.maxIterations()`, and Go uses `MaxIterations`.

Each turn of the loop is blocking from Claude's side: Claude waits for every tool's result before it goes on. This holds even when the tool function is declared async in your language. Async functions in application code have no connection to async tools, a separate Messages API feature in which Claude continues working while a slow tool runs.